**We keep most of our docs in Confluence. My understanding is that Claude's Atlassian connector can write there too, not only read. Have I got that right?**

You have. The Atlassian connector for Claude, Atlassian's Rovo MCP Server, lists four Confluence tools. Two of them retrieve: `getConfluenceContent` and `searchConfluence`. The other two write: `createConfluenceContent` and `updateConfluenceContent`. Two conditions apply. Each action runs with your existing Atlassian permissions, and your organization admin controls which read, write and delete operations are available through the Rovo MCP server settings. Confluence belongs to the core set of tools that Claude sees directly.